**Q: Does `ai-crawler-policy-matrix` in the SEO Toolkit & AI Visibility - Automations.app plugin treat AI crawler access as one allow-or-block choice read from robots.txt?**

No. The plugin's Claude marketplace listing says `ai-crawler-policy-matrix` reviews independent access preferences of three kinds: search, training and user-triggered access. Each is considered as its own preference. The robots.txt file is also just one of four listed inputs. The other three are the owner's published-content policy, provider crawler docs and verified public access. The verb the listing uses for this skill is "review", so its stated job is examining those preferences.